Kofi's colleagues work several time zones away, so requests for legal help pile up in the company's messaging tool while he sleeps. He wants to see them without scrolling every channel. The `/brief` skill in the legal plugin of Anthropic's anthropics/knowledge-work-plugins repository handles this in its morning summary, `/brief daily`, provided chat is connected.

For chat, the skill tells Claude to scan for overnight messages in legal team channels, direct messages requesting legal input, and escalations or urgent requests. It also has Claude look for mentions of legal-relevant topics: contract, compliance, privacy, NDA and terms. A salesperson's overnight direct message asking Kofi to look at an NDA matches two of these categories, as a request for legal input and as a mention of a listed topic.